**My MCP server's instructions get cut off in Claude Code. Is there a setting that lets Claude see more of them?**

Yes, on Claude Code v2.1.280 or later. Set the environment variable `CLAUDE_CODE_MAX_MCP_DESCRIPTION_LENGTH` to a number of characters. By default, Claude Code cuts server instructions and the descriptions of tools loaded upfront at 4,096 characters. Descriptions loaded through tool search, the feature that defers tool definitions until Claude needs them, are cut at 16,384.

One number replaces both limits for the MCP servers in your session. A value of `8192` doubles the room for server instructions and upfront descriptions, but it also halves the allowance for descriptions loaded through tool search.

```bash
CLAUDE_CODE_MAX_MCP_DESCRIPTION_LENGTH=8192 claude
```